IAM actions govern access to Claude Platform on AWS, and each API capability requires specific ones. They are granted through IAM policies, which state the action names being allowed and the resource ARNs (the identifiers of resources) that they cover. Anthropic publishes the action names, the ARNs and example policies for each capability of Claude Platform on AWS.